**My agent declares the GitHub MCP server, and now creating a Claude Managed Agents session returns a 400. The environment is `limited`. What am I missing?**

Check the host allowlist. In Claude Managed Agents (beta), a `limited` environment makes session creation fail with a 400 error if the agent declares an MCP server whose host is absent from `allowed_hosts`. The GitHub server's URL is `https://api.githubcopilot.com/mcp/`, so either allow that host or disable the check by setting `allow_mcp_servers` to `true` in the environment's networking.

Some SDKs spell the fields differently:

| SDK | Host list | Check override |
| --- | --- | --- |
| Java | `allowedHosts` | `allowMcpServers` |
| PHP | `allowedHosts` | `allowMCPServers` |
| C# | `AllowedHosts` | `AllowMcpServers` |
| Go | `AllowedHosts` | `AllowMCPServers` |